A transit-timetable product has separate contracts with a bus operator, the operator's ferry subsidiary and a city parks agency. Its database groups related clients under one parent row, and the ferry contact registered with a `gmail.com` address.

Matching against Anthropic's eligibility list for zero data retention (ZDR) can't use that grouping. Each legal entity is checked separately, including subsidiaries and government agencies. If the bus operator matches, the ferry subsidiary isn't covered unless Anthropic confirms it in writing. The parks agency gets its own check too.

The domain to compare is each company's primary domain. Personal email domains such as `gmail.com` are ignored, so the developer collects the ferry company's legal name and primary domain before running the match on the product's own systems.